**Q: I've just started calling Claude on Amazon Bedrock with Boto3 and `InvokeModel`, and my team lead asked me to read up on pricing in the AWS docs. I found the main pricing page on aws.amazon.com, but is there anything in the actual documentation too?**

Yes. AWS's pricing documentation for Amazon Bedrock is the Bedrock pricing guide, found at https://docs.aws.amazon.com/bedrock/latest/userguide/bedrock-pricing.html. It lives on the docs.aws.amazon.com site, under the Bedrock user guide path.

The page you probably already found is the Amazon Bedrock pricing page at https://aws.amazon.com/bedrock/pricing/, which is a separate resource. Anthropic points to both for people using Claude through the `bedrock-runtime` endpoint, where `InvokeModel` and `Converse` requests go, so the guide is the link that answers your lead's request.